**Frontify plugin in the Claude marketplace**

Frontify is a plugin listed in the Claude marketplace on claude.com. It gives access to brand guidelines, assets and creative templates that are stored in Frontify. The listing's short description reads "Access your brand guidelines, assets and creative templates," and the listing says that brand knowledge stored in Frontify "travels wherever you're working in Claude." An "Add to Claude" link appears on the listing page.